**After Claude calls `switch_tab`, I've been planning to send back "OK, switched" and a fresh screenshot. Is that the right result?**

No. In the browser use tool (`browser_toolset_20260801`), a successful call to `new_tab`, `list_tabs`, `switch_tab`, or `close_tab` is answered with exactly one `browser_state` block, with no text and no image beside it. `browser_state` is the content block in which your application reports which tabs are open; the Claude API renders the text that Claude reads from it.

After a switch to `tab-2`, the block could look like this:

```json
{
  "type": "browser_state",
  "tabs": [
    { "tab_id": "tab-1", "title": "Documentation", "url": "https://example.com/docs" },
    { "tab_id": "tab-2", "title": "Pricing", "url": "https://example.com/pricing", "active": true }
  ]
}
```

Drop both the acknowledgment string and the screenshot from these four results.